Claude Haiku 4.5 (`claude-haiku-4-5`) is the one exception to the token limits of the current recommended Claude models. It is limited to a 200K-token context window and 64K max output tokens. The other 17 models, covering the Fable, Mythos, Opus and Sonnet families plus Claude Haiku 5.5, each have a 1M-token context window and 128K max output tokens. A workload that exceeds Claude Haiku 4.5's limits needs a different current model.